**Should I just switch off web fetch caching everywhere so Claude never sees stale pages?**

Not everywhere. The web fetch tool caches results to improve performance and cut redundant requests, so what it returns may lag behind the live page. That caching is managed automatically and may change over time. Setting `"use_cache": false` (the default is `true`) fetches fresh content, but it increases latency. Reserve it for rapidly changing sources or for users who explicitly ask for fresh content.

```json
{
  "tools": [
    {
      "type": "web_fetch_20260309",
      "name": "web_fetch",
      "use_cache": false
    }
  ]
}
```

The parameter needs `web_fetch_20260309` or later, including `web_fetch_20260318`. Microsoft Foundry deployments hosted on Azure support only `web_fetch_20250910`, so they can't bypass the cache.